**Connector error codes: which ones, what status?**

The beta Connectors API, part of the Organization API on the Claude Platform, defines four, and every one comes back with HTTP status 400. Each has its own details object, which carries the same `error_code` value:

- `connector_previously_removed` uses `BetaConnectorPreviouslyRemovedErrorDetails`.
- `connector_requires_setup` uses `BetaConnectorRequiresSetupErrorDetails`.
- `connector_unavailable` uses `BetaConnectorUnavailableErrorDetails`.
- `too_many_connectors` uses `BetaTooManyConnectorsErrorDetails`.

Because all four share the 400 status, the status alone won't tell you which case you hit. The `error_code` value is what distinguishes them.